**Wait answer and late result in a single message**

The wait answer is the ordinary `tool_result` block that responds to Claude's `wait` call, which Claude makes when it has nothing else to do until an async tool on the Claude Messages API reports back. It can travel with the late result in one `user` message. Each block carries its own call's ID, here `toolu_02` for `wait` and `toolu_01` for the earlier slow call:

```json
[
  { "type": "tool_result", "tool_use_id": "toolu_02", "content": "A result arrived." },
  { "type": "tool_result", "tool_use_id": "toolu_01", "content": "Job 12 finished. FAILED test_login" }
]
```